**Claude deletes mail again after an unrelated feature is turned off**

Claude for Outlook can regain the ability to delete mail for members signed in to an organization even while the deployed manifest contains `mail.delete` in `disabled_features`. This happens when a separate list of turned-off features supersedes the manifest's and offers no way to include `mail.delete`. Switching off a single feature, whichever it is, is enough to trigger the replacement. The place where that happens is the Enterprise Admin Console.